**Is there a quick rule for telling which Claude API features fall outside Access Transparency? I'd rather not memorize a list.**

Use zero data retention (ZDR) as the first test. Any API, feature or product that ZDR doesn't cover is also outside Access Transparency, Anthropic's record of human access to your data by its personnel. Examples include the Message Batches API, the Files API and Anthropic-hosted stateful applications. To check a specific feature, look for the ZDR eligible mark in the feature eligibility table of Anthropic's data retention guide. The rule works in one direction only. Being ZDR eligible doesn't settle coverage, because the product or platform must also be listed as covered in the Surface eligibility table, and the other exclusions still apply.